Keeping cheap jobs off expensive settings is the stated goal of one plugin in claude.com's Claude marketplace. By its listing's account, it gets there by making two choices for each subagent: which Claude model runs it and at what effort level. That plugin is called Abo Fles, and its name is written in Arabic as ابو فليس.